A travel-planning agent used to read hotel pages and search for local events. Since its developer restricted the container's network, page reads return errors and searches come back thin. She is puzzled, because she knows those two tools do not run inside the container.

She is right that `web_search` and `web_fetch` in Claude Managed Agents run on Anthropic's servers. Even so, when the session's environment (its container template) uses `limited` networking, `allowed_hosts` applies to them too. The two tools react differently. A `web_fetch` call for a URL on a host that `allowed_hosts` does not match returns an error result to the agent. `web_search` omits results from hosts that the list does not match.

To restore access, she lists the travel sites in the environment:

```json
{
  "networking": {
    "type": "limited",
    "allowed_hosts": ["example.com", "*.example.com"]
  }
}
```